Looking up a contact, checking a company, changing a deal or updating a ticket in HubSpot does not have to mean switching away from Claude. Campaigns can be searched and updated the same way, and the list of covered records does not end with these five types. The Claude marketplace entry that provides this search-and-update access is the HubSpot integration for Claude.